**Where the full Bedrock ARN shows in Claude Code for VS Code**

On Bedrock, a model entry that displays only a model family or a short ID may stand for an application inference profile, and its tooltip holds the full ARN. This shortened display dates from December 1, 2026, when Claude Code 2.1.334 improved the model menu of the new look in VS Code.